The head of administration at a company with many Zoom subaccounts wants one back-office job to pull invoice reports for those subaccounts, clear out old ones, flag accounts coming up for renewal, and keep billing details current. Her developer starts by gathering the permissions.

The Zoom plugin's granular scopes reference, in Anthropic's knowledge-work-plugins repository, lists all four Zoom Billing endpoints as master-only:

- Download subaccounts' billing invoice reports: `billing:read:download_invoice_reports:master`
- Delete subaccounts' billing invoice report: `billing:delete:invoice_report:master`
- List upcoming renewal accounts: `billing:read:list_upcoming_renewal_accounts:master`
- Update billing information: `billing:update:billing_information:master`

None has an `:admin` variant in the reference. The developer notices the contrast with Get billing information, which does list `billing:read:billing_information:admin`; changing that information is shown with `:master` alone.